# Tool handling on Claude Fable 5.2 for agents written in the Claude Opus 4.1 era

An agent loop makes assumptions about the tools it declares, the input it receives and the reasons a turn can end. Moving Messages API code from Claude Opus 4.1 or earlier to Claude Fable 5.2 touches all three.

Declarations come first. The text editor, code execution and computer use tools must be on their latest versions. The text editor is declared under the name `str_replace_based_edit_tool`, and code built on its `undo_edit` command is removed.

Tool input is next. It should go through a standard JSON parser, a step shared by all code from Claude Opus 4.5 or earlier. String parameters can end in a newline, so an exact match needs to allow for one:

```python
if command.rstrip("\n") == "run-tests":
    run_tests()
```

Streaming of tool input also changes for Claude Opus 4.5 or earlier. The `fine-grained-tool-streaming-2025-05-14` beta header is dropped, and fine-grained streaming is switched on tool by tool, for the user-defined tools that need it.

A stop reason reports why the model ended its turn. Loops from Claude Opus 4.1 or earlier need branches for two values, `refusal` and `model_context_window_exceeded`. Their prompts should also be checked against Anthropic's prompting best practices.

One more limit applies if the agent uses the advisor tool, a beta feature in which a second model advises the executor model doing the task. With Claude Fable 5.2 as executor, only Claude Fable 5.2 or Claude Mythos 5.2 can advise, and the advice arrives in an encrypted `advisor_redacted_result` block. The loop cannot inspect that text. Plaintext advice was possible under a Claude Opus 4.8 executor with a Claude Opus 4.8 advisor, and code relying on it has to go.